A graduate student in epidemiology is drafting a methods paragraph, and her advisor asks where the numbers she pulled through Claude originally come from. She used PopHIVE, the plugin that serves public health surveillance data from the Yale School of Public Health. According to its listing in the Claude marketplace, PopHIVE does not rely on a single feed. It synthesizes its signals from CDC systems, Epic Cosmos, wastewater monitoring and Google Health Trends. The listing ends that list with "and more," so those four named inputs are not the complete set. In her paragraph she can name the four, attribute them to the marketplace listing, and note that PopHIVE draws on additional sources.